Checking an exported plugin locally, before it goes to GitHub and Anthropic's directory, is possible for anyone with Claude Code installed. Suppose Claude built the plugin in a Create with Claude conversation in claude.ai or the Claude desktop app and gave you a zip of its folder. Unzip it, compare the `plugin.json` manifest with the manifest documentation, and then run Claude Code's validation command on that folder. The command is:

```
claude plugin validate
```